The meta-ads-ab-test-design skill is one of twelve AI agent skills in Meta Ads Skills - Automations.app, a Claude marketplace plugin made by Automations.app. It designs a Meta Ads experiment. The plugin's listing describes the resulting design as having three elements: a single variable, a meaningful conversion metric, and guardrails.